# Decision guide: which setting stops which flow of information in Claude Desktop (3P)

Claude Desktop v20.10192.0 (2026-12-29) added or changed several administrator settings for third-party (3P) deployments that govern who receives what. Each had a limit that matters when choosing among them.

**To let users keep a chat out of the records:** set `incognitoChatsEnabled` to `true` (it was off by default). Such chats stayed out of the user's history, memory, and search, and out of the organization's telemetry. On the user's computer, Claude deleted them when it quit or, after a crash, at its next start. The model provider still received what users sent.

**To withhold the time zone from Claude:** set `locationMetadataEnabled` to `false`. Otherwise, the choice belonged to each user, in Settings > Privacy. In sessions on the user's computer, Claude could still read the computer's clock.

**To remove reply ratings:** set `rateChatsEnabled` to `false`, which took away the Good response and Bad response buttons under Claude's replies. The telemetry collector went on receiving the app's other events.

**To allow cards in replies:** turn on Interactive content, `mcpAppWidgetsEnabled`, off by default. Claude could then answer with a chart, quiz, or other card, and with pictures if web search used Brave and `imgs.search.brave.com` was allowed. OpenTelemetry left the cards out. Connectors' widgets appeared whether this setting was on or off.

**To turn off site icons:** use `disableNonessentialServices`. Web search results and sources had begun to show each site's icon, which the app got from Google by the site's main domain. The setting was broad: it also turned off connectors' widgets and other services.